Jonas runs infrastructure for a video startup. He has a shared rule template in his Claude Approvals policy file, `.claude/approvals.yml`, and wants the database migrations to follow it with three approvers instead of two, without writing a second template.

The `use` key handles this. It copies `verdict`, `override`, `if`, `paths`, `reuse`, `advisory`, and `findings` from a value named under `locals`. Whatever Jonas sets on the rule itself wins. Inside `verdict`, `findings`, and a `reuse` map, the replacement happens key by key. Any other key is replaced as a whole.

```yaml
locals:
  base:
    paths: ["infra/**"]
    verdict: { claude: comments, seats: 2 }
rules:
  - purpose: "Migrations take three people."
    use: ["@base"]
    paths: ["db/migrations/**"]
    verdict: { seats: 3 }
```

This rule keeps `claude: comments` from `base` and changes only `seats`. Its `paths` list replaces the copied one entirely, so the rule doesn't include `infra/**`.